**A report generator that takes minutes: can its reply come later?**

Say an application wrote its own `build_report` tool and wants to acknowledge Claude's call at once, then deliver the report when it is done. The Claude API allows this when the tool is a custom one and its definition is present in the request. If an earlier request listed `build_report` but the current one leaves it out, the option is gone and a 400 error comes back. The feature that defers output this way is async tools, which needs a model that supports it.